**Q: Two audio bugs in our Zoom Video SDK app: nobody can hear one tester, and another call has echo. I figure the first is mic permission and the second is speakers feeding back. Correct?**

Both guesses match the Video SDK troubleshooting reference in the Zoom plugin, a partner-built Claude plugin in anthropics/knowledge-work-plugins. For "Others can't hear me", it gives microphone permission as the possible cause and says to request mic permission. For echo, it gives speaker feedback as the possible cause and says to use headphones. Both entries are in its "No Audio" table, and both are listed as possible causes. That table's remaining entry covers a user who can't hear others, which is solved by calling `startAudio()`.